The founder of a scheduling startup has customers who use different AI tools, and each asks for an integration. He cannot build one per tool. The Model Context Protocol (MCP) answers this by providing the common layer between agents and services as a protocol. An agent connects to a server that exposes the system's capabilities, with auth, discovery and rich semantics standardized. According to Anthropic's April 22, 2026 article on reaching production systems with MCP, one remote server reaches any compatible client, including Claude, ChatGPT, Cursor, VS Code and more, in any deployment environment. Anthropic acknowledges that MCP takes a little more upfront investment. The return is an integration that is portable and carries the semantics needed for a feature-rich agent integration, so the founder builds one remote server for all compatible clients.